**Q: I thought MCP elicitation forms couldn't contain arrays at all. How would a user select several plain strings from a list?**

Arrays are allowed in one case: multi-select enums. For plain strings without display titles, the Model Context Protocol (MCP) schema, version 2026-07-28, gives `elicitation/create` forms the `UntitledMultiSelectEnumSchema`. It has `type: "array"` and a required `items` object shaped as `{ type: "string"; enum: string[] }`. The `title`, `description`, `minItems`, `maxItems` and `default` properties are optional.

```json
{
  "type": "array",
  "minItems": 1,
  "maxItems": 2,
  "items": {
    "type": "string",
    "enum": ["Red", "Green", "Blue"]
  },
  "default": ["Red", "Green"]
}
```

Note that `enum` sits inside `items` here and not at the top level of the field. If each option needs its own label, use `TitledMultiSelectEnumSchema` instead.